**How do I get a list of all our Zoom Rooms through the API, and how do I add a new one?**

Both operations use the same path and differ only in HTTP method. The Zoom Rooms endpoint inventory in the Zoom plugin for Claude (`partner-built/zoom-plugin/skills/rest-api/references/rooms.md` in the `anthropics/knowledge-work-plugins` repository) gives paths relative to the base URL `https://api.zoom.us/v2`:

```
GET  https://api.zoom.us/v2/rooms   # List Zoom Rooms (listZoomRooms)
POST https://api.zoom.us/v2/rooms   # Add a Zoom Room (addARoom)
```

The names in parentheses are operation IDs, the identifiers that Zoom's OpenAPI document gives each operation. That inventory mirrors the official Zoom API Hub document, and it notes that scopes are defined per operation, so check the API Hub operation page for the exact scopes before you implement either call.